A platform engineer named Tomás has filled in a configuration file for his cluster and wonders whether it is correct before he goes any further. He also wants to know which parts of the platform have actually been proven. The Eksplane plugin from the Claude marketplace, built for the Eksplane AWS/EKS platform, bundles an Eksplane MCP server that connects to eksplane.xyz. That server supplies trial guidance, information on what is proven, docs, example config, config checks and plan review. Tomás can compare his file against the example config and put it through a config check. The server is read-only, so it answers questions and reviews material rather than changing anything.